Every evening a hospital switchboard supervisor swaps the day staff out of the Zoom Phone call queues and puts the night staff in by hand. A colleague offers to automate the swap and needs the OAuth scopes, the permission strings, for each step.

The granular scopes reference in the partner-built Zoom plugin (anthropics/knowledge-work-plugins) gives three, each taking an `:admin` or `:master` suffix. List call queue members uses `phone:read:list_call_queue_members`. Add members to a call queue uses `phone:write:call_queue_member`. Unassign a member and Unassign all members both use `phone:delete:call_queue_member`, so removing one person and clearing the queue share a scope.

With the `:admin` suffix, the set for the shift change is:

```
phone:read:list_call_queue_members:admin
phone:write:call_queue_member:admin
phone:delete:call_queue_member:admin
```

The read scope is plural, while the write and delete scopes are singular.